# Troubleshooting: `Single sign-on authorization needed` in Claude Code

**Symptom.** You run `/install-github-app` in Claude Code, choose a repository, and the wizard displays this warning along with steps to authorize:

```text
Single sign-on authorization needed
<owner>/<repo> belongs to an organization that enforces SAML single sign-on, and your GitHub CLI token isn't authorized for it yet.
```

**Cause.** Ahead of setup, the wizard uses the GitHub CLI (`gh`) to check that you can access the repository. When the organization that owns the repository enforces SAML single sign-on and your `gh` token has not yet been authorized for it, GitHub refuses that check.

**Fix for a GitHub CLI login.** Refresh the login with the `repo` and `workflow` scopes:

```bash
gh auth refresh -h github.com -s repo,workflow
```

GitHub prompts for single sign-on during this step. Authorize the organization at that prompt.

**Fix for a personal access token.** If your credential is a personal access token held in the `GH_TOKEN` environment variable, the authorization happens on the token itself. Open github.com/settings/tokens, select **Configure SSO** on that token, and authorize the organization.

**Last step in both cases.** Run `/install-github-app` again.

**Older versions.** Claude Code releases before v2.1.273 reported this condition with a different warning, `Admin permissions required`. On one of those releases, that warning for a repository in a SAML-enforcing organization can mean that the token lacks single sign-on authorization.